**"It's signed by Anthropic, so it must be ours"**

Bea, a cloud administrator at a furniture maker, drafts an AWS trust policy so that Claude can use a role from Slack. Her draft accepts any unexpired token that Anthropic signed for AWS, and she considers it finished.

That draft could admit a token belonging to someone else. In Claude Tag's Federated agent access, where Claude presents short-lived signed identity tokens, every Claude Tag organization's tokens come from the same issuer, and every organization's AWS tokens share the same audience. Signature, issuer, audience and expiry can therefore all pass for another organization's token.

The subject is the part that names Bea's organization, and every connection type requires a subject check. At minimum, her policy must require the subject to start with her **Subject prefix**:

```
wimse://identity.anthropic.com/org/<your organization ID>/agent/
```